**Q: `version` on the Managed Agents agent update call: pass it or leave it off?**

That depends on who else can write to the agent. In Claude Managed Agents (beta header `managed-agents-2026-04-01`), `version` on `agents.update` is an optional concurrency key holding the agent's current version.

Supply it when concurrent writers are possible. A mismatch returns a 409, so you always update from a known state. In Python:

```python
client.beta.agents.update(
    agent.id,
    version=agent.version,
    system="You write lesson plans for 45-minute classes.",
    betas=["managed-agents-2026-04-01"],
)
```

Leave it off when a single flow owns the agent, such as a CI job that syncs checked-in agent definitions. Without `version`, the update applies unconditionally and the server increments the version number itself.